# Worked Example: From One Todo to Memory Files with `/start`

The `start` skill (`/start`) belongs to Anthropic's productivity plugin in the anthropics/knowledge-work-plugins repository. It initializes the task and memory systems and opens the unified dashboard. Besides first-time setup, its stated uses are bootstrapping working memory from an existing task list and decoding the nicknames, acronyms and project codenames in a user's todos.

During the first-run memory bootstrap, Claude checks every task for four kinds of shorthand: possible nicknames, acronyms or abbreviations, project references or codenames, and internal jargon. The skill illustrates the interactive decoding with this example:

```
Task: "Send PSR to Todd re: Phoenix blockers"

I see some terms I want to make sure I understand:

1. **PSR** - What does this stand for?
2. **Todd** - Who is Todd? (full name, role)
3. **Phoenix** - Is this a project codename? What's it about?
```

Should a later task mention Todd again, Claude does not repeat the question, since it asks only about terms that are still undecoded.

The answers fit the template for `CLAUDE.md`, the working memory file of about 50–80 lines. An acronym and its expansion belong under Terms, a nickname with full name and role under People, and a codename with its description under Projects. The template's remaining sections are Me and Preferences.

Claude also creates the `memory/` directory. There, `memory/glossary.md` serves as the full decoder ring for acronyms, terms, nicknames and codenames. Individual profiles go in `memory/people/{name}.md`, project details in `memory/projects/{name}.md`, and teams, tools and processes in `memory/context/company.md`.